`**bold**` in a `doc-calls` block, the call-tree block of the html-plan plugin in Anthropic's claude-plugins-community repository, marks a new symbol. A row that starts with `+` but has no bold is a new call to something that already exists. Each line ends with its location as `@ path:line` and, if needed, a remark written as `-- one clause`. A blank line starts a new entrypoint.

```
+   <**SendLaterMenu**/>      @ web/src/composer/SendLaterMenu.tsx:12
+     POST /api/scheduled     @ web/src/api/scheduled.ts:9
-   legacyQueue(message)      @ web/src/composer/queue.ts:30   -- no longer used
```

Here `SendLaterMenu` is a new symbol, while `POST /api/scheduled` is a new call to an existing one.